Apps that offer Sign in with Claude, the beta feature for using a Claude account as a login elsewhere, aren't managed by Anthropic. Before approving, a user should check the app's name and web address. Whatever is shared falls under the app's own terms and privacy policy. If the app is unfamiliar or doesn't seem trustworthy, the right choice is "Decline." An app that was already approved can be unlinked if it appears in the user's list of external apps.